# Decision guide: which attestation status am I looking at?

The Compliance API endpoint `GET /v1/compliance/organizations/{organization_id}/security_posture` returns five `status` values that involve an attestation or an accepted risk. Two questions separate them.

**First, is the control manual or automatic?** A manual control can be checked only by a person. An automatic control reads a value from the organization, typically a setting, and some automatic controls compare that value with a recommended one.

**Second, is an attestation in effect?**

| Control kind | Situation | `status` |
|---|---|---|
| Manual | Attested as Completed, and the attestation is in effect | `attested_completed` |
| Manual | Attested as Accepted risk, and the attestation is in effect | `attested_accepted_risk` |
| Manual | Attesting is possible, but no attestation is in effect | `not_attested` |
| Manual | Nobody in the organization can attest to it | `attestation_not_enabled` |
| Automatic | The check fails, and an accepted risk is in effect | `failed_check_accepted_risk` |

Two pairs in this table are easy to confuse.

The first pair is `not_attested` and `attestation_not_enabled`. A control with `not_attested` is open to attestation, so it can go on a list of items for someone to attest. A control with `attestation_not_enabled` cannot, since no one in the organization is able to attest to it.

The second pair is `attested_accepted_risk` and `failed_check_accepted_risk`. Both involve an accepted risk that is in effect, and the `passed` rating includes such controls whether they are manual or automatic. The difference is the kind of control: the first is manual, while the second has an automatic check that is currently failing.